**Q: The employment-legal plugin gives non-lawyers a speech about attorney review. That's just a legal disclaimer, right?**

The plugin's own wording rejects that label. In the cold-start-interview skill of the employment-legal plugin (Anthropic's claude-for-legal repository), the message for non-lawyers says plainly, "This isn't a disclaimer." It presents the framing as the plugin knowing the difference between two things. One is what the plugin is good at: research, organization and structure. The other is licensed legal judgment about the user's specific situation, which the skill says a tool can't give.

The message closes with a cost argument, which is the skill's own claim: "A few hours of a lawyer's time at the right moment is usually cheaper than the mistake."